One month is the point past which a search result earns lower confidence and should be flagged as potentially outdated. Within the current month, confidence is moderate since things may have changed; within the current week it is good; and material from today or yesterday supports high confidence about current state. These four bands make up the freshness scale that Claude uses under knowledge-synthesis, a skill in Anthropic's enterprise-search plugin.